Priya runs marketing for a regional chain of bike shops. More of her customers now say they asked an AI assistant where to buy, and she wants a tool built around that kind of search. Her company already works with Anthropic, so she would also like to know which model sits underneath any product she considers.

The Claude Marketplace has a listing that speaks to both questions: the AirOps AI Marketing Platform. Its category line reads "AI Search Platform | Powered by Claude." The first half tells Priya that the product is classed as an AI search platform, and the second half tells her that it runs on Claude. The product comes from AirOps, which says it helps marketing leaders win AI search. Priya can read the AirOps listing in the Claude Marketplace to see what the platform offers and how to buy it.